**Q: I came across a Claude plugin called "The Machine." Is that one of Anthropic's own plugins, and what does it do?**

No, it isn't made by Anthropic. The Machine is a plugin in the Claude marketplace whose listed maker is The Machine, which shares its name with the plugin. The listing does carry the "Anthropic verified" mark, which may be why it looks like an Anthropic product, but the maker credit goes to The Machine.

As for its purpose, the plugin connects Claude to your own Machine. Its marketplace description adds that it comes with skills telling Claude when and how to use that Machine, for your to-dos, promises, people and how you write.